**The error code on a Claude API 429**

The error code is what lets a program separate two kinds of 429 `rate_limit_error` from the Claude API: an ordinary rate limit, and the monthly spend cap of the organization's usage tier. The distinction matters for retry logic. A 429 caused by the tier's spend cap comes without a `retry-after` header, and requests go on failing until access resumes, so sending them again doesn't clear it.